**`claude agents` stopped with its background service**

`claude agents` had its shutdown behavior changed in Claude Code 2.1.295 (October 8, 2026). The change concerns the case where `claude agents` is stopped together with its background service, which applies on macOS and on Linux without the service installed. Running sessions then stop in about a minute unless `claude agents` is run again, and Claude Code shows a notice that says so.